**I've got a new notebook and an unrelated bug fix ready for the Claude Cookbooks. Bundling them into one PR should be fine and saves the reviewers time, right?**

No. The contributing guide for the anthropics/claude-cookbooks repository asks contributors to keep pull requests focused, and it defines that as "One feature/fix per PR." Your new notebook is a feature and the bug fix is a fix, so each belongs in its own pull request. Once they are open, the guide has one more request about how you handle them: respond to feedback, which it spells out as addressing review comments promptly.